Interactive connectors, the connectors that show live apps inside a conversation, are available for all users on Claude, Cowork, Claude Desktop, and Claude for iOS/Android. Some related features have narrower availability: the side panel, full-site views, and opening or pinning interactive connectors from Claude's navigation. These are rolling out on the web and in Claude Desktop to accounts with the new Claude experience, and they aren't available on Claude Mobile yet.